**Why `terraform show` fails right after an upgrade from 0.1.0**

A failing `terraform show`, or a `terraform state show` that prints nothing for an existing 0.1.0 resource, is expected until the new version has run its first `apply` or `apply -refresh-only`. That run is one-way, since returning to 0.1.0 afterward is impossible, so anyone who might want the old state file should copy it. The state conversion itself is automatic. This behavior belongs to version 0.2.0 of the Anthropic Terraform provider.